Premium seats on the Claude Team plan, the seat type with significantly more usage than Standard seats, cost $125 per member per month billed monthly. With annual billing the price is $100 per member per month. These are US prices that exclude applicable taxes; pricing, currency and tax handling vary by region. Prices and plans can change at Anthropic's discretion.